Unequal dropout between trial arms can signal informative missingness, so a protocol can check for it by tabulating why participants left and comparing time to discontinuation with Kaplan-Meier (KM) and log-rank methods. For gaps in covariates, the options are multiple imputation or, when few values are missing, a complete case analysis. The report then covers patterns, the number and percentage missing, reasons in each arm, sensitivity results and the effect on conclusions. Anthropic's clinical-trial-protocol skill, in the anthropics/life-sciences repository, sets out this approach.